**My cost report shows IDs like `claude_proj_01KGp4eZNug9ri4kE35RSppq`. Where do the names come from?**

Usage and Cost Analytics API reports grouped by project (a beta feature for Claude Enterprise organizations with access to project tags) list each claude.ai project by ID and never by name. The names come from a second call, to the Claude Enterprise Analytics API, made with the same Analytics API key you used for the report. The ID's prefix tells you which endpoint to call:

| Prefix | Endpoint |
| --- | --- |
| `claude_proj_` | Get Chat Project Usage |
| `chan_` (the new projects experience) | Get Project Usage |

Your example starts with `claude_proj_`, so use Get Chat Project Usage. If the report contains both prefixes, call both endpoints.